**I'm new to all this and the employment-legal plugin says Box isn't connected. How do I fix that, and am I stuck until I do?**

You aren't stuck. The cold-start-interview skill in Anthropic's claude-for-legal repository gives example instructions for this exact case, and they differ by product. In Claude Cowork the path is Settings → Connectors → Add → Box → sign in. In Claude Code you add the Box MCP to your config or add it via `/mcp`. The employment-legal plugin still works without Box, but you paste documents in yourself. Once Box is connected, document pulls become automatic.